**Q: My reconciliation script expects one Cloud Audit Logs decrypt entry per Claude `anthropic_access` event, and it keeps failing. Is my matching wrong?**

The one-to-one assumption is the problem. With customer-managed encryption keys (CMEK), your cloud KMS audit log, whether CloudTrail, Cloud Audit Logs, or Azure Monitor, records Anthropic's use of your key. Keys are cached for short periods during operation, so an individual human read does not necessarily produce its own decryption entry. Counting those entries therefore won't reliably count reads. Give each log its own job. The Access Transparency feed, meaning the events in your Compliance API Activity Feed, is the per-access record of views by Anthropic personnel. The KMS log independently confirms key usage patterns. Remove the rule that every access event needs a matching decrypt.